A genealogist has spent forty messages with a research assistant on Claude Fable 5.1 untangling her grandfather's records. She now wants to pursue his two brothers in separate threads without losing what the assistant worked out.

Claude Fable 5.1 has preserved thinking: the Claude API ties every `thinking` block to the `system` prompt, the `tools` and all the messages that came before it. That leaves the developer two designs.

The first is a true branch. Each new thread replays the original history unchanged up to the point of the split and then appends its own turns, and the earlier reasoning stays valid.

The second covers every other case, such as a clean thread about one brother. Reasoning cannot be carried into a new conversation, so pasting selected thinking blocks there does not work. The new thread opens with a written summary of the findings instead.